**Briefing for a go/no-go meeting on file checks**

**The decision.** Whether to adopt file checks, a feature of Inference hooks. When a member uploads a covered file on claude.ai, Anthropic sends its details to the organization's AI security server, which can allow or deny the upload before the file is stored or reaches Claude.

**Eligibility.** The feature is in beta for Claude Enterprise organizations, and not all of them can use it. An organization on a HIPAA-ready Enterprise plan is one example of those that can't. Confirm this point first.

**Interaction with data settings.** Zero data retention makes no difference to how file checks work. The same is true of customer-managed keys.

**What the server learns about each upload.** The request, called a file frame, goes beyond the file's own details. It identifies the member by ID, email address and group names, each only when available. It names the app that the member used and includes the conversation ID if the app sends one. A server rule can therefore consider who uploaded the file and from which app, provided that it copes with absent values.

**A coverage point that attendees may not expect.** Some files that Claude produces are checked too. If Claude saves a file such as a spreadsheet to a project from the environment where it runs code, a file check covers it. Project documents that Claude writes there are not included in that coverage.

**Items to settle in the meeting.**

1. Is the organization's plan able to use the beta?
2. Which member and app details should the server's rules use?
3. How should the server treat files that Claude saves to a project from its code environment?